**Q: What do I actually walk away with if I finish the Research Desk workshop?**

Anthropic's Research Desk workshop, a Claude Managed Agents exercise in the GitHub repository anthropics/cwc-workshops, says a participant ends up with four things:

- a head-of-research agent that you can ask portfolio questions;
- a pool of filing analysts, agents that read SEC filings and that the head of research dispatches on demand;
- a memory store that accumulates the desk's knowledge across runs;
- a weekly memo that writes itself.

The workshop's word "desk" refers to this arrangement of many agents working in parallel, sharing one memory and coordinated by the agent you talk to. The code is workshop sample code, and its README says it is not maintained and not accepting contributions.